A graduate student with personal approval for defensive security work has generated three keys for Claude, one per side project, and hard-coded them into notebooks he plans to publish on his code-hosting account.

An individual holding Defense Access in Anthropic's Cyber Verification Program may use only one API key, and only until December 15, 2026. That single key must be stored in a password manager or local secrets store, never shared or placed in source code, and replaced at least every 7 days. The student should strip the keys from his notebooks, drop down to one, keep it in his password manager, and replace it weekly. Anthropic may limit the lifetime of API keys under the grant to 7 days, and it may disable API keys from December 15, 2026 onward.